A legal team that wants new regulatory developments collected on a schedule, sorted by importance and summarized in a digest can start from a template in Anthropic's claude-for-legal GitHub repository. The agent screens feed items against the team's own materiality threshold, and for anything in the always-material tier it also does a quick comparison with the team's policy library to look for gaps. That template is Reg Monitor (`reg-monitor`), which is deployed as a Claude Managed Agent.